**Q: Okay, I made a subagent called code-improver in Claude Code. How do I actually run it, and how can I tell it's the one doing the work?**

Ask Claude to hand the task to the subagent by name, in plain language:

```text
Use the code-improver agent to suggest improvements in this project
```

Claude delegates to the custom subagent, which scans the codebase and returns its improvement suggestions. You can confirm the handoff in the transcript: a tool call row appears with the subagent's name and a short task description, for example `code-improver(Suggest code improvements)`.

If Claude reports that it can't find a subagent you just created, restart Claude Code and make the request again.